**New to this plugin. Does the S&P Global earnings preview collect what executives said into a "Management Quotes" box?**

It doesn't. The `earnings-preview-single` skill in the S&P Global plugin tells Claude not to put management quotes under a separate heading. Instead, key quotes from the company's most recent earnings call are woven into the page 1 narrative where they are relevant, and they serve as supporting evidence for the points of the thesis. Each one is formatted as an indented blockquote. A reader therefore meets an executive's words next to the argument that they support, within the thesis itself.